**The system prompt as an alternative to a prefill**

The system prompt, sent in the `system` field of a Claude Messages API request, can take over some jobs of a prefill (a final `assistant` message that Claude continues) on models that reject prefills, such as `claude-opus-5-6`. End `messages` with a `user` message. Then describe the output format in the system prompt, or ask there for a direct answer to avoid a preamble. An instruction doesn't guarantee how the response starts, so check the text in code. A Python example:

```python
message = anthropic.Anthropic().messages.create(
    model="claude-opus-5-6",
    max_tokens=1024,
    system="Give a direct answer with no preamble.",
    messages=[{"role": "user", "content": "What is Latin for ant?"}],
)
```